Two colleagues at a houseplant subscription shop run the same Terraform configuration for their Claude resources. Both signed in with `ant auth login`, yet only one of them seems to be acting under that login. The other works in a terminal where a token was exported for an earlier experiment.

The explanation is the credential lookup order of the Anthropic Terraform provider (beta). The command `ant auth login` saves a profile, a named configuration file that the provider uses. However, the environment variables `ANTHROPIC_API_KEY` and `ANTHROPIC_AUTH_TOKEN` rank ahead of it, and either one alone overrides the login.

To make the provider use the profile, remove whichever variable the shell exports:

```bash
unset ANTHROPIC_API_KEY
unset ANTHROPIC_AUTH_TOKEN
```

Terraform can then be run again from that shell.